**Redeploying the old MDM profile didn't bring devices back**

*I figured pushing our original MDM profile again would pull Claude Desktop off the Enterprise Admin Console. Devices still open the console's configuration. What am I missing?*

Once a device has moved to the console, simply deploying the profile again doesn't move it back. To return to MDM or bootstrap server delivery, deploy your earlier profile with two keys set: `deploymentMode` set to `3p` and `disableDeploymentModeChooser` set to `true`. Devices return to the profile's configuration at the app's next launch. Leave a key that restricts the deployment mode in the profile afterward. On Claude Desktop 2.37337.0 or later, a device without such a key goes back to the admin console's configuration at its next launch, without asking the user.